**Q: Controller here. Can Claude's Finance plugin use our materiality thresholds and produce workpapers that look like ours?**

Yes, once you customize it. The skills in Anthropic's pre-built Finance plugin are generic templates until you rewrite them in a customize session, which you start with **Edit with Claude** in the plugin's menu. Connect your ERP or data warehouse. Share your chart of accounts, materiality thresholds, and close calendar. For reference documents, point Claude at last period's close package and your memo template.

After that, the `/variance-analysis` skill decomposes by your drivers and flags what crosses your thresholds, and the `/reconciliation` skill produces workpapers in your format. Save the plugin when the session ends to keep the customized skills.